**Q: I want to scope a smart reports delegate in Claude Enterprise by cost center, but the option isn't offered. Where do those choices come from, and how many can I pick?**

A delegate's scope, meaning what that person can run smart reports on, comes in three kinds: **Group**, **Department**, and **Cost center**. Groups are taken from **Organization settings > Groups**. Departments and cost centers are offered only when your identity provider provisions members through SCIM with those attributes, so check whether yours sends a cost center attribute.

If your organization has more than one kind of scope, you select the kind in the first dropdown menu. The values go in the second dropdown. Each person can be given up to 50 values of each kind.